Once exit tickets are sorted, each pile calls for a different response. Students who passed move on toward the forward standard or the next lesson. Those who came close get a small-group session or conferring move that addresses their particular gap. Students who need the material again get a specific reteach strategy, and a persistent gap earns a Tier 2/3 flag. These three routes, labeled Got it, Almost there and Needs re-teaching, form the Next Steps part of the English language arts plan in `k12-lesson-differentiation`.